A founder, contracts manager, business lead, or someone in HR or procurement who can consult an in-house or outside attorney picks option 2, "Non-lawyer with attorney access," when setting up the commercial-legal plugin from anthropics/claude-for-legal. Option 1 covers attorneys, paralegals and legal ops working under attorney oversight, while option 3 is for a non-lawyer handling matters alone, without regular attorney access. The three choices answer the question of who will use the plugin day to day, which comes in Part 0 of its cold-start interview.